**Q: With server-side fallback, one request can involve more than one attempt. How do I know which settings each attempt ends up using?**

The Claude API defines that. Server-side fallback, in which another model takes over a refused request, is configured through the `fallbacks` field in the request, and there are rules for how each attempt's settings resolve.

Anthropic's "Server-side fallback requests" reference covers three topics: the rules for the `fallbacks` field itself, the resolution of settings for each attempt and how server-side fallback works with other features. Read the third part for every other feature that your request uses. If one of them is fast mode, the speed of a fallback attempt is covered separately under "Fallback with fast mode".